**Q: Someone on my team said the Claude API can now keep a conversation's state on the server. If we use that, will we need to rewrite our response parsing?**

Your teammate is right about the feature, and your parsing can stay as it is. The beta Messages API describes server-held conversation state, called a Thread, with the type `BetaMessageThreadParam`. That type is one of two shapes: `BetaThreadCreateParams`, which asks the server to hold a conversation's state, or `BetaThreadContinueParams`, which resumes from an earlier response. Using a Thread changes what you send, but the response shape is unchanged, so code that already reads a beta Messages response keeps working on responses to requests that create or continue a Thread.